**Fallback credit error: is not valid for model**

```text
fallback_credit_token: is not valid for model `{model}`
```

This 400 `invalid_request_error` belongs to Claude's fallback credit beta (`fallback-credit-2026-07-01`), in which a retry redeems a token from a refused request. It means that the model used on the retry isn't a permitted fallback model for this refusal. There are two fixes: switch the retry to one of the permitted fallback models, or drop the token.